**Q: We built a plugin that only some coworkers will care about. I don't want to push it on everybody, but people should be able to grab it themselves. Which Claude org setting does that?**

Choose **Available to install**. In a Claude Team or Enterprise organization, this availability value lists the plugin for members to find. Each member installs it if they want it, and they can remove it later.

To set it, go to the **Inventory** tab of **Plugins & skills**, or the **Plugins** page, in **Organization settings**. Open the menu at the end of the plugin's row, select **Default access**, and pick **Available to install**. If the menu shows just **Available**, that is the same value under a shorter label.